A developer who wants complexity analysis and optimization recommendations for a slow function, without installing or configuring anything, can paste the code into a browser. The amount pasted is typically anywhere from a few lines up to whole functions. The free web interface that Anthropic offers for this, as described in "Optimize code performance quickly" on October 6, 2025, is Claude.ai.